**Q: Our binder-gauntlet run on PD-L1 passed, which was a nice surprise! Can I tell my group to expect similar accuracy on our own target?**

No. The README for the PD-L1 sample of the binder-gauntlet skill in anthropics/life-sciences says of a pass: "Passing here proves your tools, your `TOOLS.md` and your reading of the rubric; it is not an accuracy estimate for anything else." Here `TOOLS.md` is the file that tells Claude how to call each tool on your machine, and the rubric is `rubric.md`, used to score a run. The README describes the PD-L1 IgV domain as an easy target for structure-based design and warns against reading a good run on it as a forecast for your own targets.